# Worked Example: Two Matters, Two Sources of Protection When Using Claude

A lawyer on a Claude Team plan has two tasks. One is preparing for a lawsuit, and the other is reviewing a contract with no litigation in view. The reasoning below follows Anthropic's perspective as of June 2026, which is not legal advice.

**The two doctrines.** Attorney-client privilege protects confidential communications between lawyer and client about legal advice. The work-product doctrine protects material that a lawyer prepares in anticipation of litigation. In Anthropic's view, disclosure to a non-adversary vendor bound to confidentiality waives neither one. Lawyers already rely on that footing with e-discovery platforms, document-review vendors, court reporters and translators.

**Matter 1: lawsuit preparation.** Work product is the natural starting point. *Warner v. Gilbarco* (E.D. Mich.) stressed that disclosure to an adversary can waive the protection, while disclosure to a third party under a duty of confidentiality typically does not. *Morgan v. V2X* (D. Colo.) approved protective-order language allowing confidential information to be uploaded to an AI tool if the provider is contractually barred from training on it, retaining it or disclosing it beyond what rendering the service requires. Anthropic says its commercial terms are built around this line. Neither decision is appellate, and other courts may differ.

**Matter 2: contract review.** Work-product protection is generally tied to litigation, and its scope varies by jurisdiction, so it is not the focus here. Attention shifts to attorney-client privilege, where it applies, together with Anthropic's contractual no-training and confidentiality commitments. Neither depends on litigation.

**Common to both matters.** The Team plan falls under Anthropic's commercial terms, so its customer content is by default not used to train Anthropic's models. The same default holds for Enterprise plans, the Claude Platform and the API.